**Q: How do I find out who was put in charge of Claude's setup for a given Slack channel, and when Claude's app was added there?**

Query the Compliance API activity feed, `GET /v1/compliance/activities`, for three activity types. `ccr_channel_manager_added` records an org owner or admin assigning an organization member to manage the Claude-in-Slack configuration of one Slack channel. `ccr_channel_manager_removed` records an owner or admin removing that member's assignment. Each assignment covers a single channel.

For the app itself, `ccr_slack_channel_joined` records Claude's Slack app joining a channel. Note its conditions: it describes a public Slack channel, joined at an organization administrator's request.

```
GET /v1/compliance/activities?activity_types[]=ccr_slack_channel_joined
```